An agent that directs video runs dozens of steps for every brief and every user, and one wrong decision along that chain breaks the finished piece. Runway therefore needed a reasoning model that combined capability, speed and affordability rather than trading one away. It made Claude Sonnet 5.5 the default for Runway Agent. Explaining the choice in Anthropic's case study, Chief Product Officer Anthony Maggio said Claude "balances intelligence, speed and cost very strongly."